`imageUrl` is the field of an image annotation in Anthropic's PDF Viewer plugin that points to the picture to be placed, such as a signature added by `/pdf-viewer:sign`. It accepts local file paths or HTTPS URLs and does not accept data: URIs. A local path looks like this:

```json
"imageUrl": "/path/to/signature.png"
```

Users can also drag and drop the signature image directly onto the viewer.